**With an "in process" self-hosted worker for Claude Managed Agents, each session still gets its own directory, right?**

No. In process means that whichever worker claims a session also executes that session's tool calls itself, and it does so in one shared working directory. The pattern doesn't give a session a fresh filesystem, so sessions handled by that worker use the same directory, for example `/workspace`.

This is the arrangement that the self-hosted sandboxes quickstart uses, where a single `ant` CLI worker runs every session in one process. Should you want a fresh filesystem for each session, the beta also offers the sandbox-per-session pattern, in which a poller launches a new sandbox for each session it claims.